Some evals respond to the thing you are editing, stay steady across a few repeated runs, and leave evidence of why one variant beat another. Others barely react, swing between runs, or return an unexplained number. Given a choice of eval, or of a slice within one, for iteratively improving a Claude-powered app, take the first kind. The rule of thumb behind that selection is to maximize signal per token.